**Building a dashboard of credits earned on retried Claude refusals. Is there a running total somewhere in the response?**

The outcome object isn't cumulative. A response reports its fallback credit result in `usage.fallback_credit`, and that object describes the one response that contains it. To track many retries, record the object from each of them yourself.

With streaming, the object arrives twice: first in `message_start`, then again in the final `message_delta`. Both belong to the same response, so count it once.

Fallback credit is in beta, and the outcome object comes with the `fallback-credit-2026-07-01` beta. The betas `fallback-credit-2026-06-01`, `server-side-fallback-2026-07-01` and `server-side-fallback-2026-06-01` provide the token fields on a refusal but not the outcome.